**`settings:periodDay`, `settings:periodWeek` and `settings:fixUsage`**

Three actions in Claude Code's `Settings` keybinding context serve the `/usage` screen. `settings:periodDay` (default D) shows the last 24 hours in the `/usage` plan breakdown, and `settings:periodWeek` (default W) shows the last 7 days. `settings:fixUsage` (default F) sends your session the `/usage` recommendations that Claude Code can apply. It works when the `/usage` footer offers a fix, and it requires Claude Code v2.1.305 or later.